**Q: Does the campaign-plan skill use one set of success measures for everything, or does it depend on the kind of campaign?**

It depends on the kind of campaign. The campaign-plan skill in Anthropic's marketing plugin lists success metrics for five campaign types: awareness, lead generation, product launch, retention/engagement, and event/webinar. Each type has its own table of five metrics, along with what each one measures. An awareness campaign is tracked with measures like reach and share of voice, lead generation with total leads and cost per lead, and a product launch with signups or trials. Retention/engagement campaigns look at churn rate change, among others, while event/webinar campaigns include registrations and attendance rate.